`betas` is an optional list of strings on the Anthropic Terraform provider's `anthropic_beta_bedrock_memory` resource. Its values are sent in the `anthropic-beta` header, in addition to `managed-agents-2026-04-01`, which is always sent, and the provider's own `betas`. Changing only this list updates the resource in place. If the API stops accepting one of the values, correct the list and run:

```shell
terraform apply -refresh=false
```